Anchored on, Model choice, Why not and Swing are the four bullet labels that ground each narrative stage in a report from clinical-trial-forecast, Anthropic's skill for estimating whether a clinical trial meets its goal. The skill's report style guide requires exactly four bullets per stage, one for each label. Repeating a label across consecutive bullets is forbidden. If several sources anchor the same stage, they are placed in that stage's table instead of becoming extra Anchored on bullets.